Two friends built a cycling log for iPhone over a weekend, with Claude Sonnet 5 writing ride recaps. One of them proposes scrambling the secret string in the code and releasing the app as it stands. Their Swift setup uses Claude for Foundation Models, the beta package that exposes Claude through Apple's Foundation Models framework on the OS 27 betas:

```swift
ClaudeLanguageModel(name: .sonnet5, auth: .apiKey("YOUR_API_KEY"))
```

The `.apiKey` mode takes a Developer API key scoped to one workspace, and it exists for development only. Once an app ships with that key inside, anyone can extract it and make requests that are billed to the owners' account. Before release, the pair should change `auth:` to one of the two shipping options: `.appAttest`, where Apple's App Attest service proves the app is genuine and no back end is needed, or `.proxied`, where their own server adds the credential.